**A billing manager wants Admin API access**

Someone who manages billing details in a Claude Console organization tries to create a Console Admin API key, then tries signing in with the `org:admin` scope. The `billing` role permits neither, and the same holds for `user`, `claude_code_user` and `developer`. Of the five organization-level roles in Claude Console, the one required for both actions is `admin`.